A food-delivery startup keeps its web client and its server in two GitHub projects. A change to the order format touches both, and the developer has been starting a separate agent run for each. One Claude Managed Agents session can mount several repositories. In the Go SDK's beta namespace, each repository is a session resource with its own `OfGitHubRepository` entry:

```go
resources := []anthropic.BetaSessionNewParamsResourceUnion{
    {
        OfGitHubRepository: &anthropic.BetaManagedAgentsGitHubRepositoryResourceParams{
            URL:                "https://github.com/org/frontend",
            MountPath:          anthropic.String("/workspace/frontend"),
            AuthorizationToken: "ghp_your_github_token",
        },
    },
    {
        OfGitHubRepository: &anthropic.BetaManagedAgentsGitHubRepositoryResourceParams{
            URL:                "https://github.com/org/backend",
            MountPath:          anthropic.String("/workspace/backend"),
            AuthorizationToken: "ghp_your_github_token",
        },
    },
}
```

Every entry states its `URL`, `MountPath` and `AuthorizationToken` separately. The slice becomes the `Resources` field of `anthropic.BetaSessionNewParams` in the call to `client.Beta.Sessions.New`.